`size` on a `ResourceLink` (the block that points to a server-readable resource) is an optional number in the Model Context Protocol (MCP) schema version 2026-07-28. It gives the size of the raw resource content in bytes, measured before base64 encoding or any tokenization, if that size is known. Hosts can use it to display file sizes and to estimate context window usage.

```json
{
  "type": "resource_link",
  "uri": "file:///project/src/main.rs",
  "name": "main.rs",
  "size": 1024
}
```